Every month the finance lead at a meal-kit delivery company reconciles one AWS invoice, and she doesn't want a separate vendor bill for the new Claude-powered menu planner. The engineers, for their part, already manage permissions through AWS roles and would like to keep doing so.

Claude Platform on AWS suits both groups. It gives access to the Claude Developer Platform through AWS infrastructure, and Anthropic operates it. Charges go through AWS Marketplace billing. Access is controlled with AWS IAM, the AWS identity and permissions system. Requests are authenticated with SigV4, the AWS request-signing scheme. Setup takes two required values with no default fallback: an AWS region (`AWS_REGION`) and a workspace ID (`ANTHROPIC_AWS_WORKSPACE_ID`) that routes requests to the company's Claude workspace. Amazon Bedrock is a different, partner-operated service that AWS runs.